**A CI runner shares a subnet with our tunnel proxy. Is that a way into our MCP servers?** This is Claude Enterprise with an MCP tunnel.

Yes, if the runner can open a connection to the proxy. The proxy is the part of the tunnel stack in your network that decrypts Claude's requests and forwards them to your MCP servers, and it doesn't authenticate whoever calls it. Any process that can reach it, inside your network or not, can reach the servers behind it. The tunnel also brings no credentials of its own to those servers: it doesn't authenticate to them. Each MCP server therefore has to check its callers itself, and the way to do that is to require OAuth on every one.